Pet-care leaflets at a veterinary clinic are written by Claude through a cURL script that waits for the whole reply. The developer now wants a second mode that shows text as it arrives, and has started hunting for a separate address and a different set of headers.

No second setup exists to find. Streaming and non-streaming cURL calls to the Claude Messages API both go to `https://api.anthropic.com/v1/messages`, both pass the JSON body with `-d`, and both set the same three headers: the content type, the API key and the API version. One shell function can serve the two modes:

```bash
call_claude() {
  curl https://api.anthropic.com/v1/messages \
    -H "Content-Type: application/json" \
    -H "x-api-key: $ANTHROPIC_API_KEY" \
    -H "anthropic-version: 2026-10-21" \
    -d "$1"
}
```

Streaming is switched on inside the body, by adding `"stream": true` to the JSON handed to the function.